**Added a new range to our Claude IP allowlist, got a 200, and traffic from it is still refused**

We're migrating to new servers today. I replaced the list two minutes ago and the response shows the new range. What did I do wrong?

**Answer:** Probably nothing. A change made through the Claude API's beta Replace IP Allowlist endpoint (`POST /v1/organizations/ip_allowlist`) isn't instant: it normally applies within about 15 minutes, and it can take longer. During that window, an added range can still be refused, which matches what you see. The reverse also holds, so a range you removed can still be accepted for a while. Wait for the change to take effect before moving traffic to the new servers' range.